**Q: When is it worth splitting Agent Skill procedures into their own files, and what stays behind in the main one?**

Consider it once the workflows become large or complicated, with many steps. Move each into a separate file, and leave an instruction in `SKILL.md` (the Skill's main file) telling Claude to read the one that matches the current task. With file names of your own choosing, it could look like this:

```markdown
**Creating new content?** → Read [creation.md](creation.md)
**Editing existing content?** → Read [editing.md](editing.md)
```

Claude reads additional files only as needed, whereas every token of a loaded `SKILL.md` competes with conversation history and other context. Link each workflow file directly from `SKILL.md`, because Claude might read a file only partially when it is referenced from another referenced file.